To call the Claude API from a Java project that Maven builds, add a single `<dependency>` element with three child elements. They identify the group, the library within that group, and the release to use, which is 3.27.0 in this case:

```xml
<dependency>
    <groupId>com.anthropic</groupId>
    <artifactId>anthropic-java</artifactId>
    <version>3.27.0</version>
</dependency>
```

These coordinates resolve to the Anthropic Java SDK, found under group `com.anthropic` as `anthropic-java`.